**Security practices for the Ruby MCP tutorial client**

The security best practices attached to the Ruby client in the Model Context Protocol (MCP) tutorial "Build an MCP client" number three. API keys should be stored securely in `.env`, the file from which the client loads environment variables such as `ANTHROPIC_API_KEY` by using `dotenv`. Responses from the MCP server should be validated. Tool permissions should be treated with caution.